Before sketching a table for an internal training report, a data analyst at a publishing house needed to decide what one row should stand for: a person, a course, or something narrower. Her data would come from the Claude API's organization Academy endpoints, so she checked the unit they work with.

That unit is the `AcademyEnrollment` object, defined as "One member's record in one Claude Academy course." It is not a summary of a person across all their learning, nor a roster for a whole course; it pairs one organization member with one course. The analyst therefore made each row correspond to one `AcademyEnrollment`, that is, one member in one course. To gather the enrollments for her organization's members, she used the listing call `GET /v1/organizations/academy/enrollments`.